For the server clock, the Claude for Manufacturing plugin takes the account time zone when the plant runs Oracle NetSuite, and the `UTCTime` field of `ARS200MI_ServerTimeZone` when it runs Infor M3. Usage and open demand follow a similar split between the two ERP systems: NetSuite offers usage history, and the M3 call for this input is `MMS080MI_LstMtPlByItmWhs`.